**The "do everything" trap**

The "do everything" trap is an adoption problem described in Anthropic's guide on scaling agentic coding across an organization. The guide says that agentic tools are enthusiastic but don't always have enough context to be impactful, and that new users often hand them massive, unbounded tasks and get poor results. Its proposed solution is test-driven development (TDD), which supplies the agentic coding tool with guardrails and clear success criteria.